A paralegal who has just joined a deal team has Harvey connected in Claude but does not know which project collections or research materials are open to her. She would rather see a list than guess at names.

The Harvey MCP server includes discovery tools for this. A discovery tool reports what is available instead of answering a legal question. There are two of them. List Vault Projects lists the available Vault projects, and List Knowledge Sources lists the available knowledge sources. Harvey's Claude marketplace listing gives their purpose as "so you always know what is available for access." With those two lists, she can see which Vault projects and knowledge sources she can reach before turning to analysis over a Vault project or a research question.